**The preview of my PDF form looks perfect in the Claude chat, so it's safe to email it out now, right?**

Not yet. The preview in chat shows the form's visual design, but you need to download the actual PDF to test its interactivity. A good-looking preview hasn't confirmed that the fields work.

Download the file Claude created, open it, and run three checks before distributing it:

- Click the fields.
- Try the dropdowns.
- Check the tab order.

On a registration form, for instance, click into the name and email fields, open the ticket type dropdown, and tab through the form. Share it once everything works correctly.